For bank transactions in QuickBooks Online or Xero books, one Claude marketplace plugin lists a booking tool, `book_bank_transaction`, a bulk counterpart, `bulk_book_bank_transactions`, and an approval tool, `approve_bank_transactions`. The `bulk_` prefix also appears on `bulk_assign_classification` and `bulk_create_transactions`, and `complete_report_run` sits in the same list. All six tool names belong to the listing for NumbersGame MCP.